To keep replies short, the Go developer of a warehouse sorting tool sets the output limit to one token, reasoning that a shelf code of A, B or C needs no more. Against `claude-opus-5-6`, responses come back with `stop_reason` `max_tokens` and sometimes contain no answer at all.

Thinking is on by default for this model, and its tokens draw on the same limit as the visible reply. A model that thinks therefore needs room, such as `1024` instead of `1`, even for a single letter. The Messages API parameter is `max_tokens`, spelled `MaxTokens` in the Go and C# SDKs and `maxTokens` in Java and PHP.

When a reply fails the tool's check and `stop_reason` is `max_tokens`, a `text` block might be missing entirely. The code should tolerate that, raise the limit and resend the request.